**`content_scan.reason` on plugins (Anthropic Ruby SDK)**

`content_scan.reason`, a plugin field, became an enum in Anthropic Ruby SDK 2.21.0, released on 2026-12-14. Its values switched from kebab-case (words joined by hyphens) to snake_case (words joined by underscores). Any code still comparing against the old strings stops matching, and no error is raised to signal it.

```
credential-exposure -> credential_exposure
```